Finding out whether a customer text was queued, sent, delivered, read or failed means looking at its delivery events. Claude can view those events, along with the message's content, channel and status, once it is connected to the Sent connector for SMS, WhatsApp and RCS messaging. Three tools in Sent's tool list deal with messages: `messages.activities.list`, `messages.get` and `messages.send`.